A Claude API credential is a prerequisite for routing support tickets with Claude, and it can take a form suited to the environment. Workload Identity Federation is one option when the router runs as a service. CLI sign-in is one option when a developer works on their own machine. These two are examples of suitable credentials for their respective settings.